An architecture diagram for a drone-photography company's caption tool groups Claude offerings by cloud logo, putting Amazon Bedrock and Claude Platform on AWS in the same box. The developer then can't explain why the two are billed differently.

Sorting by operator clears it up. Three cloud platforms are operated by Anthropic and billed through a marketplace:

- Claude Platform on AWS
- Claude Models on Google Cloud (Anthropic managed)
- Claude in Microsoft Foundry

Partner-operated platforms form the other group. On Amazon Bedrock and Claude Models on Google Cloud (Google managed), the cloud provider invoices you. The two AWS options therefore land in separate boxes, as do the two Google Cloud options. If the company wants an Anthropic-operated service on AWS, that is Claude Platform on AWS, billed through AWS Marketplace.